**Filling in a feature matrix by cloud**

A no-code chatbot builder publishes a table of what each Claude deployment option supports. The developer is adding a row for letting Claude choose how long to reason, and needs to know its release status per platform and what to put in the data retention column.

The feature is adaptive thinking, in which Claude determines per request whether to think and for how long, enabled with `thinking={"type": "adaptive"}` on supported models. Its status is stable on each of these:

- Claude API
- Amazon Bedrock
- Amazon Bedrock (bedrock-runtime)
- Claude Platform on AWS
- Claude Models on Google Cloud (Anthropic managed)
- Claude Models on Google Cloud (Google managed)
- Microsoft Foundry

For the retention column, adaptive thinking is eligible for zero data retention (ZDR). The entry needs a footnote, because restrictions apply to Covered Models.